Four paid tuning rounds into a natural-language-to-SQL helper on the Claude API, its developer finally worked out that the score's random wobble was larger than the gain he was hoping to find. He wants to know when he should have caught this.

The property he was missing is resolution, the eval's ability to detect the change being sought. It gets checked at two points: once before the first full pass of the eval, and again before round 1 of a hillclimb (the loop of repeated changes scored against the eval). Finding the problem after several paid rounds is the expensive route. The check compares the noise floor on the target metric with the headroom (ceiling minus baseline) and with the smallest improvement worth shipping. When the floor exceeds either, more reps of each case are the cheapest remedy, followed by more cases.